An hour ago, a retailer's identity administrator added a "Store Managers" team in the company's identity provider. Now she wants it in Claude and is tempted to rebuild it by hand. Her organization is on a Claude Enterprise plan with SCIM directory sync enabled, so a manual copy is unnecessary.

With SCIM directory sync, identity provider groups sync to Claude automatically and show a sync indicator in the groups list. To refresh manually, she goes to Organization settings > Groups and clicks "SCIM Sync," the button next to "Add group."

Once Store Managers appears, it accepts custom role assignments and spend limits the same way as a manually created group. The differences are that a synced group can't be renamed or deleted in Claude, and its members are managed in the identity provider. To add a new manager, she makes the change there.